**Chat data flow in Claude Desktop on 3P**

Chat conversations in Claude Desktop on third-party (3P) run against the inference provider that the organization has configured. Whatever Claude reads during a conversation becomes part of that conversation, and so it goes to the provider. The history of Chat conversations is kept on the user's device. Nothing is synced to a server, and no server-side index of past conversations exists.